**Archive versus delete for sessions**

Archive and delete are the two ways to close a Claude Managed Agents (beta) session. Archive blocks new events and preserves the history. Delete is permanent and removes three things: the session record, its events and its sandbox. Neither operation works on a running session, so the session must reach the `idle` status first. For a session that is still active, send `user.interrupt`, which stops the model response, and wait for `idle` before choosing either operation.